**Change request: set the Amazon Bedrock retention mode to `none`**

**Background.** Our AWS account has zero data retention (ZDR) for eligible end customers on Amazon Bedrock. This change sets the account's retention mode to `none`.

**Reason.** In mode `none`, Amazon Bedrock blocks every model that would store requests or responses. Because the mode blocks models, we check ours before making the change.

**Scope.** The model check and the mode change are repeated in each AWS region that we use. They apply only to accounts that have ZDR, so the account for our own usage is excluded. The earlier access request worked differently: it was needed once for the account and not per region.

**Stop conditions.**

- *The account or project serves Claude Fable.* We don't change the mode, since `none` can block Claude Fable, and we contact the Anthropic account team. The team must also be told about such an account, and must answer, before it is opted in.
- *The account or project was set up for Enterprise Frontier Safeguards.* We ask the account team before changing its mode. An account already serving end customers with Enterprise Frontier Safeguards should not be chosen for ZDR; a different account is used.

**Model check.** Our Anthropic terms may cover models that AWS's program doesn't include. For each model other than Claude Fable, we send the request described under "Check a model's effective mode and allowed modes" in AWS's data retention guide. Only `bedrock-mantle` has this request. If `allowed_modes` lacks `none`, we leave the mode alone and contact the account team.

**Commands for `bedrock-runtime`.** We record the current mode first. The `bedrock-mantle` endpoint has its own setting, which these commands don't change.

```bash
aws bedrock get-account-data-retention --region us-east-1
aws bedrock put-account-data-retention --mode none --region us-east-1
```